**Q: I'm having Claude walk me through the NVIDIA OpenShell quickstart for Claude Managed Agents. It can create the environment key for me too, right?**

No. The `openshell-sandbox` setup skill in `anthropics/claude-quickstarts` tells Claude that adding the environment key is the one step it cannot do for the user. The key is the credential that the poller on your machine uses against the self-hosted environment, a work queue that your machines claim sessions from. You add it yourself:

1. In the Console, open Environments, then `quickstart-self-hosted-sandbox-openshell-env`, then Keys, and mint a key.
2. Run `cp .env.example .env`.
3. Uncomment `ANTHROPIC_ENVIRONMENT_KEY=` in `.env` and paste the key there.

The skill also tells Claude never to print the environment key.